**Q: I want to estimate prompt size before sending. Will Claude's token counting accept a conversation with async tools, and what goes into the number?**

Token counting supports async tools, and it follows the same rules as a Messages request. The count covers these async-related items:

* The wait tool.
* The text that the API adds to results.
* Any call that Claude still receives after a compaction summary.

The second and third items are easy to overlook in a rough estimate of your own. The added text isn't something you wrote, and a call from before a compaction summary can still be part of what Claude receives. Counting the request you plan to send accounts for all three.